Priya leads engineering at a logistics company. She wrote a pull request review checklist that Claude Code follows on her laptop, and now three groups want it: her own squad, a sister team with different repositories, and the platform group, which wants one version for everyone.

Her checklist is a Claude Code skill, a folder with a `SKILL.md` file inside, and Claude Code offers three main ways to share one. Committing it to the Git repository under `.claude/skills` gives it to everyone who clones that repo, which suits her squad. Packaging it in a plugin and distributing that plugin to a marketplace lets people in other repositories discover and install it. Deploying it through enterprise managed settings puts it across the whole organization with the highest priority, which is the route for standards that must be the same everywhere.